**A missing option for pulling in repository code**

Kenji, a backend developer, wants to bring files from his code repository into a Claude conversation so that Claude can draft release notes. He looks through the menus for the repository option a teammate once described and can't get it to turn up.

The option is **Add from GitHub**, and it isn't supported in the unified Claude experience, where chat and Claude Cowork share one conversation. Kenji can confirm which experience he has from the message box: if both **Chat** and **Cowork** options appear, the unified experience hasn't been enabled for his account yet. Accounts on the same plan can differ, so his teammate's screen may not match his.

The unified experience is available on Pro, Max, and Ultra plans, and on Team and Enterprise plans where **Chat and Cowork unified** is turned on.